**`system` as a list of text blocks for large-context caching (Python)**

The `system` parameter of the Claude Messages API can take a list of text blocks, which lets a long document be cached. Instructions go first, the document second, and `"cache_control": {"type": "ephemeral"}` goes on the document block. The cached prefix covers the entire system message, while the user's question is not cached. This Anthropic Python SDK example uses `claude-opus-5-6`:

```python
client = anthropic.Anthropic()

response = client.messages.create(
    model="claude-opus-5-6",
    max_tokens=1024,
    system=[
        {"type": "text", "text": "You are an AI assistant tasked with analyzing legal documents."},
        {
            "type": "text",
            "text": "[Insert full text of a 50-page legal agreement here]",
            "cache_control": {"type": "ephemeral"},
        },
    ],
    messages=[{"role": "user", "content": "What are the key terms and conditions in this agreement?"}],
)
```